**Setting or lowering the no-connection time limit: immediate effect**

The no-connection time limit on a Linux SSH host for Claude Desktop affects existing work as soon as an administrator sets or lowers it. Each remote server that has already had no connection for longer than the new limit stops within two minutes and ends its Claude Code engines, and their running turns are lost. Tell users first, and try the limit on a host where no one else has work running.